**Q: I heard SEP-2567 added an annotation for marking a tool result field as a handle. What's the syntax?**

SEP-2567 has no such syntax, because the annotation is only an idea that it lists as future work. The proposal (Sessionless MCP via Explicit State Handles, created 2026-03-11) says a follow-up could declare how handles, meaning server-minted state IDs such as `basket_id`, connect one tool's output to another tool's input. It offers two example mechanisms: shared JSON Schema `$defs` referenced across a server's tool input and output schemas, or a tool annotation that marks a result field as a handle. Neither is part of SEP-2567. Under that proposal, Model Context Protocol clients and models infer the relationship from naming and tool descriptions.